Twelve flows exist in Anthropic's Small Business plugin, but only eleven appear as command folders. Those eleven are `/call-list`, `/close-month`, `/grow-pipeline`, `/marketing-monday`, `/monday-brief`, `/pay-the-bills`, `/plan-payroll`, `/reactivate`, `/report-pack`, `/restock` and `/tax-prep`. The remaining one starts on HubSpot + Gmail, the same connector gate as the skill that contains it. It is the scheduled inquiry chain, and it sits within the `speed-to-lead` skill.